LOINC, SNOMED CT and RxNorm are coding systems that a healthcare developer may need Claude Code to know when working with HL7 FHIR R4, a standard for exchanging healthcare data. All three are covered by a single agent skill for Claude Code. That skill is FHIR Developer, whose specialized FHIR R4 knowledge includes these coding systems.